Checking that the page and SDK assets load cleanly is part of debugging a Zoom Meeting SDK web join timeout: the browser's DevTools Network tab should show no 4xx or 5xx HTTP error responses for them. If the user is in an enterprise environment, the next move is to request the organization's allowlist policy for Zoom web traffic. In the partner-built Zoom plugin for Claude, these are the third and fourth debug steps of the Meeting SDK web reference on join timeouts and browser restrictions.